One session can carry both a slow deploy and an unrelated writing task at the same time. The program that makes this happen launches the deploy as soon as the agent's call shows up on the event stream, talks to the agent during the wait, and reports the deploy's outcome afterward. In Claude Managed Agents, a beta product that uses the header `managed-agents-2026-04-01`, such a program is a client for async tools, and the deploy is a custom tool whose code the client runs.